**The agent panel doesn't prove a Claude Code team formed**

The agent panel in Claude Code lists both teammates and subagents, so entries in it do not confirm that an agent team exists. Even with the experimental agent teams feature enabled, Claude may sometimes use subagents, workers that report back within one session, instead of creating a team. If that happened, ask again and explicitly request an agent team.